**`Shader`, `Svg`, `Raster`, and `Image` in Claude Code mods**

These four graphic elements each work on only some surfaces:

- `Shader` draws a backdrop on the GPU over an `Svg`. Desktop only.
- `Svg` draws an SVG document. Desktop and VS Code.
- `Raster` draws a grid of colored cells. Terminal only.
- `Image` draws a picture. Terminal and Desktop; in the Desktop app it requires Claude Code v2.1.337 or later in the Code tab.

A mod's `ui.render` hook gets them, like other elements, from `$.ui.resolve(e)`.